An e-commerce catalog cleaner has a live panel for each worker in a large job. The product manager asks for two buttons on each panel: one to send the worker a hint and one to halt it.

The job is a workflow run in Claude Managed Agents dynamic workflows (beta, header `managed-agents-2026-04-01`). The server creates threads for the run as the workflow needs them. A thread is one agent's context-isolated event stream, and these have the ordinary `type` `session_thread`.

The viewing side of the panel works: the client can list, read and stream each one like any child thread. The two buttons can't be built per worker, because a client can't send input to a run's thread or interrupt it by its ID. What the panel can offer is a job-level stop control, which asks the agent to stop the run and so stops the run's threads.